Tomás is a client service associate at an advisory practice. His day is a string of small chores: correcting a client's details, logging what was said on a call, seeing where a prospect stands, and finding out when the next appointment is. He asks which of these he could handle from Claude.

The practice uses Wealthbox, a CRM (customer relationship management system) for financial advisors, and the Wealthbox connector for Claude covers each chore. With it, users can search and update contacts, and review and add notes. They can track opportunities across their pipeline. The connector also lets them manage projects and workflow templates, look up or create tasks, and check calendar events and meetings tied to any client.

For Tomás, the correction is a contact update, the call log is a note, the prospect is an opportunity, and the appointment is a calendar event or meeting.